**Alex Lieberman on Claude Design**

Alex Lieberman, cofounder of Morning Brew and Tenex, gave Anthropic a statement about how he uses Claude Design. He said: "Anytime I'm working on design directions for Tenex's site, new brand assets, or presentations, Claude Design is the first place I go." Lieberman also commented on moving work into code, saying that the handoff between Claude Design and Claude Code makes the process of going from prototype to production seamless.